Archiving normally clears a session's files within about 1 hour on Docker Compose, but a session that ended by a failure is the exception: archived or not, self-hosted Claude Managed Agents removes its files 7 days after its last turn. The same 7 days apply to an idle session with no tool call waiting. Deleting a session clears the files within about 2 hours. In each case, what the stack removes is the session's `/workspace` volume.